**How do I connect to my MCP server from Go so Claude can use its tools?**

*First time doing this. I have an MCP server that I start as a command. What's the connection code?*

Connecting uses the MCP Go SDK, imported under the alias `mcpsdk`. You create a client that identifies your app, then open a session over a command transport:

```go
import mcpsdk "github.com/modelcontextprotocol/go-sdk/mcp"

mcpClient := mcpsdk.NewClient(&mcpsdk.Implementation{Name: "my-app", Version: "1.0.0"}, nil)
session, err := mcpClient.Connect(ctx, &mcpsdk.CommandTransport{Command: exec.Command("mcp-server")}, nil)
if err != nil { log.Fatal(err) }
defer session.Close()
```

Replace `mcp-server` with your own command. From that `session` you can list the server's tools and convert them with the Anthropic Go SDK's `mcp` package, for use in the beta tool runner that automates Claude's tool use loop. Keep the session open until the runner is done.